Hosting on Azure or on Anthropic changes which Claude models a Microsoft Foundry developer can use for a credited retry after a refusal, yet the header question has one answer. Claude Mythos 5.2, for example, is listed only for the Anthropic-hosted offering. The header options are given for Microsoft Foundry as a whole: either July header (`fallback-credit-2026-07-01`, `server-side-fallback-2026-07-01`) or either June header (`fallback-credit-2026-06-01`, `server-side-fallback-2026-06-01`). Any one enables the fallback credit beta on the Messages API.